**Our team assumes any general-purpose AI deployment will already meet life sciences compliance rules. Does Anthropic agree?**

No. On its Life sciences AI adoption index page, Anthropic states that compliance frameworks in this industry set a bar "that most general-purpose AI deployments weren't designed to clear." The frameworks it names as examples are GxP, 21 CFR Part 11 and the EU AI Act. The claim is about most general-purpose deployments, not every one, but it runs against your team's assumption that such a deployment will satisfy those frameworks as it stands.